On Monday, an engineering manager named Oksana switches her mobile app repository's approval rules from trial to enforced. Twelve pull requests opened the previous week are waiting, and her team wants to drop them into the GitHub merge queue right away.

They need one step first. Claude Approvals adds a check that follows the repository's policy file, and those twelve pull requests were evaluated in observe mode, before enforcement began. An open pull request can still carry its neutral check from that period, and GitHub counts neutral as passing. Approvals also doesn't evaluate the commits that a merge queue creates.

Oksana therefore has the team rerun the **Claude Approvals** check on each open pull request before queuing it. A pull request that is queued before the rerun can merge without meeting the policy she just started enforcing.